One developer builds an agent that assembles a dataset; another builds an agent that chats with users and fields their questions all day. Both run on Claude Managed Agents (beta), yet they should open their sessions differently. The dataset is a single deliverable, like a report, a PR or another artifact, so that session starts with `user.define_outcome`, the event that sets a rubric-graded goal. The chat agent handles conversation and a stream of requests, so its session starts with a plain `user.message`.